The anthropic-sdk-ruby CLAUDE.md warns that much logic in the Anthropic SDK for Ruby is duplicated. GA and beta twins include `resources/messages.rb` and `resources/beta/messages.rb`. Some entry points come in fours: `create`, `stream`, `stream_raw` and `count_tokens`. The platform clients each derive their own base URL and attach per-attempt auth, and Bedrock and Vertex also rewrite the request in `adapt_request`. A fix usually has to reach every twin, and shared pieces such as `Helpers::Messages` and `AWSAuth` are preferred over parallel copies.